**Q: Chunking browser mic audio into Zoom Scribe. How many seconds per chunk, and how many at once?**

Begin with 5-second chunks. That is the starting value recommended by the Scribe skill in the partner-built Zoom plugin (`anthropics/knowledge-work-plugins`) for browser microphone pseudo-streaming, where short audio uploads are repeated in place of a long-lived stream. The skill gives 5-10 seconds as the acceptable range for chunk size, and 2-3 as the number of concurrent in-flight chunks. These are starting values for a pattern that the skill reserves for lightweight demos or rough incremental transcripts, not its preferred production design for live audio capture.